**Seeing all matching commands partway through a Claude Code prompt**

Someone who is halfway through writing a prompt and wants to insert a command can browse the matches as a list in Claude Code, using Tab to open it when not in fullscreen. Typing only the bare name of a skill from a plugin also finds it. Until version 2.1.265 of September 8, 2026, just one suggestion appeared for slash commands typed mid-prompt.